**Two ways to equip a prototype builder, compared**

A developer joins for a month to build a prototype on Claude Platform on AWS that sends messages and counts tokens. The team lead weighs an API key against Claude Console access.

**Option A: an API key.** An API key is presented as a bearer token in place of AWS SigV4 authentication. The principal needs `aws-external-anthropic:CallWithBearerToken` for this. Because that permission works at the authentication layer and corresponds to no route, the lead adds the route-mapped actions as well: `CreateInference` for `POST /v1/messages` and `CountTokens` for `POST /v1/messages/count_tokens`.

**Option B: the Claude Console.** Signing in requires `aws-external-anthropic:AssumeConsole`, and the resulting session spans the organization, not a single workspace. Several consequences fall outside the developer's IAM policy, since some Claude Console pages bypass IAM action checks:

- With either Claude Console role, Developer or Admin, those pages show usage, cost, and rate limits for the whole organization, whatever the policy allows.
- The Admin role additionally exposes request metadata on the **Logs** page.
- An Admin session can alter settings that IAM does not govern, such as the organization's spend limit and the spend limit of each workspace.

**Outcome.** The prototype needs two API routes and has no use for organization-wide figures or settings. The lead picks Option A and grants `CallWithBearerToken`, `CreateInference`, and `CountTokens`, leaving `AssumeConsole` out of the policy.